With ten minutes left before lunch, Sofia, a product manager who can find her way around a terminal, wants to show her team a rough agent that answers questions about their feature backlog. She has the `anthropics/agent-sdk-workshop` repository cloned.

A new breakout, which is an agent folder under `02-breakouts/`, takes about 5 minutes to create there:

```bash
cp -r extend/_template 02-breakouts/my-agent
# Edit 02-breakouts/my-agent/config.py — pick tools, write a prompt
# Drop some JSON in 02-breakouts/my-agent/data/
./workshop breakout my-agent
```

The first command copies the starter directory to a new folder called `my-agent`. Sofia then opens the Python file `config.py` in that folder to pick tools and write a prompt. Her backlog goes in as JSON under `data/`. The last command runs the breakout. When she later wants more depth than this quick start gives, the recipe `extend/add-a-breakout.md` has the detailed version.